**My MCP server does not appear in Claude for Desktop**

You added an MCP (Model Context Protocol) server, yet Claude for Desktop shows no sign of it. Three things deserve attention. A relative path to the project should be replaced with an absolute one. The app needs a complete restart, done by fully quitting it and opening it again. The syntax of the configuration file where the server is declared, `claude_desktop_config.json`, should also be checked for mistakes.